"I already get suggestions as I type, so what would this add?" asks Devon, a frontend developer with a red test suite and no time to trace it.

Autocomplete in Copilot or Cursor suggests the next few lines. Claude Code is an agent, which means it takes a whole task. Devon can type "fix the failing tests", and Claude Code reads files, runs commands and makes edits across multiple files until the job is done.

For a first attempt, a good choice is a bug that is tedious but not hard, the kind that keeps getting put off. A prompt like this is enough, with the real path filled in:

```
the test in [file] is flaky, figure out why
```

Devon does not need to explain how the code works first. It is better to let Claude Code read the code itself.